Where is the answer once a Java call to the Claude API comes back? It is held in content blocks, so the code streams them, flattens each one through `block.text().stream()`, and prints `textBlock.text()` for whatever remains. The object holding those blocks is a `com.anthropic.models.messages.Message`, which the Anthropic Java SDK hands back from `client.messages().create(params)` when an `AnthropicClient` is given a `MessageCreateParams`.

```java
Message response = client.messages().create(params);
response.content().stream().flatMap(block -> block.text().stream()).forEach(textBlock -> System.out.println(textBlock.text()));
```